**Q: Once an RFQ is quoted, does Claude for Manufacturing keep its intake form on the Open work page for good?**

No. `Open work: <company>` is the plugin's private page for paused RFQs, sourcing events and dashboard links, and closed items leave its working blocks. A paused line counts as closed out when it is quoted, declined or withdrawn, or when a sourcing event is decided and closed by the buyer. The line then moves to the `## Closed` heading with its date, in this form:

```
- <reference> | <state> <close date>
```

The close date is the first date after the reference. The line's files, such as an intake form or bid record, are dropped 90 days later.